Hannah negotiates software deals for a logistics company. A vendor is licensing her company patents, copyrights and trade secrets, and the draft promises that the product infringes no one's patents. It says nothing about who pays if that promise proves false. She wonders whether she is covered.

Anthropic's claude-for-legal repository has a skill for this, `/ip-clause-review` in the ip-legal plugin, and two of its consistency checks apply. First, Claude asks whether the warranties cover everything the grant covers. According to the skill, a non-infringement warranty limited to patents leaves gaps in a license that also covers copyrights and trade secrets. Second, Claude asks whether the indemnity covers what the warranty promises, because in the skill's words a warranty without indemnity is "a promise without a remedy."

Both findings would appear among the cross-clause consistency flags in the memo that Hannah's attorney reviews.